`claude_code.mcp_server_connection` is the OpenTelemetry event that Claude Code logs when an MCP server connects, disconnects, or fails to connect. It carries `status` (`"connected"`, `"failed"`, or `"disconnected"`), `transport_type` (such as `"stdio"`, `"sse"`, or `"http"`), `server_scope` (such as `"user"`, `"project"`, or `"local"`), `duration_ms` for the connection attempt, `is_plugin`, and an `error_code` on failure. The configured `server_name` and the full `error` message appear only when this variable is set:

```bash
export OTEL_LOG_TOOL_DETAILS=1
```